**Dedicating a key to one EFS customer in the Claude Console**

To reserve an encryption key for a single customer under Enterprise Frontier Safeguards (EFS) on Claude Platform, mark it as theirs while adding it. A missing option is a reason to stop: exit the dialog box without finishing and register the key through the Admin API. When the option is there, the path is the Data retention page, then **Encryption keys**, then **Add key**, and the checkbox to select reads **Use this key exclusively for one of your customers**.